**Keeping tokens out of logs and permissions small**

No token and no environment variable should ever appear as printed output in a workflow log of the anthropics/claude-code repository, and every GitHub Actions workflow there should declare minimal permissions. Coding agents, Claude Code among them, receive both instructions in one line: "Keep each workflow's `permissions:` block minimal, and never print tokens or environment variables in workflow logs." The line belongs to the security hardening guidance in the repository's `CLAUDE.md`.